Kwame hesitates to cap how long Claude Code cloud sessions may run on his team's hardware. A developer who hits the cap in the middle of a long task might lose the session outright, which is what he remembers from an older install.

The outcome depends on the version of the self-hosted runner, the process that executes sessions in a self-hosted environment (public beta, Team and Enterprise plans). The cap is `--kill-session-after-min <n>`, a wall-clock limit in minutes.

On Claude Code v2.1.260 or later, the runner releases a session that reaches the limit, so it can resume on its user's next message. The runner terminates the session only if it's still on the runner when the grace window set by `SELF_HOSTED_RUNNER_MAX_LIFETIME_GRACE_MS` ends. Before v2.1.260, the runner terminated the session at the limit, which matches Kwame's memory.